**Creating an action URL through Google Cloud: which address?**

We reach Claude through Google Cloud (Anthropic managed). Does the user profile enrollment link call need a different body there, or just a different address?

**Answer:** The body stays the same, `{"action": {"type": "enroll_end_user"}}`. The address changes, and so does the bearer token. On Google Cloud (Anthropic managed), the Create Action URL endpoint, which makes a link sending a profile's end customer to the Verification Portal, is called like this:

```bash
curl https://claude.googleapis.com/v1/projects/$ANTHROPIC_GOOGLE_CLOUD_PROJECT/locations/global/claudeOrganization/invoke/v1/user_profiles/$USER_PROFILE_ID/action_urls \
    -H 'Content-Type: application/json' \
    -H 'anthropic-version: 2026-10-21' \
    -H "Authorization: Bearer $(gcloud auth application-default print-access-token)" \
    -d '{"action": {"type": "enroll_end_user"}}'
```

It sends `Content-Type: application/json` and `anthropic-version: 2026-10-21` as headers.